# Choosing optional arguments for `anthropic_beta_claude_tag_slack_channels`

The `anthropic_beta_claude_tag_slack_channels` data source of the Anthropic Terraform provider lists the Claude Tag channels of the Slack workspace named in `slack_workspace_id`. Four optional arguments shape the request, and each answers one question.

**Is one channel enough?** Set `slack_channel_id` (String) to Slack's identifier for it, the value found in the channel object's `slack.channel_id`. Do not use the channel object's `id`. The result then holds only that channel, or nothing at all when the channel is not set up.

**Are stored values or effective values needed?** To see what each channel has stored for itself, leave `include_inherited` out or set it to `false`. To see what applies in a channel once the settings levels above it are counted, set it to `true`; every member of `sources` will then name the level its value comes from.

**Should the fetch be limited?** Give `max_items` (Number) the largest number of items to fetch. A value of 0 does not mean an empty list: both 0 and an unset argument fetch all items.

**Does the request need more beta values?** List them in `betas` (List of String). They are added to the `anthropic-beta` header on top of two other contributions: the provider's own `betas`, and `experimental-claude-tag-2026-10-21`, which the data source always sends.

A configuration that asks for effective settings on at most ten channels looks like this:

```hcl
data "anthropic_beta_claude_tag_slack_channels" "effective" {
  slack_workspace_id = "T0123ABCD"
  include_inherited  = true
  max_items          = 10
}
```